**Can I run the thinking probe's self-test on every commit? It's only a health check, so I doubt it shows up on the bill.**

It does show up. `drop_block_probe.py --self-test` verifies Claude's preserved-thinking check by calling the model you name in `--model`. A run consists of three short requests: one that mints a thinking block and two that replay it, first unchanged and then with the first user message edited. All three are billed at that model's normal rates, so targeting Claude Sonnet 5.5 means paying Claude Sonnet 5.5 prices each time the job fires.

As with any run that exercises the model, state the cost and get approval beforehand. Use a test key, and don't run it against production traffic.